The error text below is returned by the Claude API with status 400 during a turn that mixes the `web_fetch` server tool, called directly by Claude, with a client tool:

```text
`web_fetch` tool use with id `srvtoolu_01HxbWnMRmbWyMfUtJKC45rA` was found without a corresponding `web_fetch_tool_result` block
```

Its cause is a follow-up user message that carries content after the client `tool_result` blocks, which ends the assistant turn before the deferred fetch runs. Strip the message down to the `tool_result` blocks to avoid it.